**Q: Claude API rejected my credit token on a fallback credit retry. What now?**

Step down through simpler retries. Fallback on Claude Platform means sending a refused request to another model, and a fallback credit retry is a retry that uses a credit token. The Claude API can reject that token. When it does, the recovery pattern is a sequence of attempts in which each retry is simpler than the one before it. One constraint applies while you step down: the recovery should not run server tools twice. Anthropic's refusals and fallback examples show the pattern in "Recovering from a rejected fallback credit retry."